**Planning a Content Calendar in the social-content-engine Skill**

Anthropic's small-business plugin, published in the GitHub repository anthropics/knowledge-work-plugins, contains a skill called social-content-engine. Among the skill's reference files is a worked example, `okonkwo-campaign.md`, about a sample business: Okonkwo Mechanical, an HVAC company that Ray Okonkwo runs with four techs. The example follows a July social media run through the content calendar, design generation in Canva, and copy written in the owner's voice.

Planning starts when Ray asks, "We've gone quiet on Facebook. Can you get us posting again?" The example has Claude open the existing content calendar before anything else. None exists yet, so Claude says so and settles a cadence, meaning how often to post, before drafting. The cadence is fitted to what the business can sustain. For a four-tech shop with an office manager, Claude calls three posts a week realistic and two comfortable, and suggests starting at two and adding the third once the habit sticks. Ray picks two a week for 30 days.

The calendar has six columns: Date, Channel, Path, Theme, Asset type and Angle. Path records how each row is produced: "Canva (social)", a repurpose of an earlier design, or "Text-only". The themes are Useful, Offer, Proof and People.

Claude then restates how the rows divide among the paths and asks for approval:

```
Six rows go through Canva. One row is a repurpose of the Jul 8 design, so
it costs no generation. One row is text-only email. Good to lock this?
```

The repurposed row is the Jul 8 Facebook post, which reuses that day's Instagram design at 1200×630.